Before a translation agency's delivery log records "this is the text Claude sent to the connector", the developer wants evidence stronger than a heading. A tool can return text that merely looks like a `[Text from file ...]` entry in a Compliance API transcript.

For text sent through a file in a remote session (Claude Enterprise only), the `tool_use` block's `input` holds `sha256:<hash>:<path>`, and that hash allows a check:

1. Fetch the transcript with `tool_result_max_bytes=-1`, since entries are truncated to 10,000 bytes by default.
2. Take an entry that is untruncated and drop its first line.
3. Compute SHA-256 over the remaining UTF-8 text and compare it with the hash in `input`.

A match confirms the sent text. Connector results saved to a file have no hash to check. For chat messages, the cap is `tool_result_max_chars`, and its default is 10,000 characters.